To get less reasoning out of Claude Fable 5.2 after migrating from Claude Opus 4.8, turn the depth down, because thinking can't be disabled on this model. There are two reasons to tune it: reasoning is charged as output tokens, and it draws on the `max_tokens` limit that also has to hold the reply. Workloads that previously ran without thinking should have `max_tokens` reviewed. The control for depth is `effort`. Test its levels against your own evals on Claude Fable 5.2 instead of reusing what worked for Claude Opus 4.8.